**Working out which identity a new API key acts as**

An identity-linked API key acts as a user or a service account, and the Claude Compliance API reports which one when the key is created. On the `platform_api_key_created` entry from `GET /v1/compliance/activities`, a tagged ID such as "user_01HX..." for a user or "svac_01HX..." for a service account is found in `principal_id`. The kind of identity, one of "user", "service_account" or "unspecified", is found in `principal_type`. Both are absent when the created key has no link to an identity.